**The model added to the Java SDK on 2026-06-30**

Two versions of the Anthropic Java SDK were published on 2026-06-30. Version 2.47.0 covered Claude Managed Agents features such as event delta streaming and agent overrides. The other one, version 2.46.0, added support for a new model, and that model was claude-sonnet-5.